# Questions and Answers: Enrollment Links for Claude API User Profiles (Beta)

**What does `enroll_end_user` mean in the Claude API's beta user profiles?**

It is the `type` value of an object called `BetaUserProfileEnrollEndUserAction`. That object describes one event: the end-user represented by the user profile enrolls in a program. The field is written as `type: "enroll_end_user"`.

**Where does that object fit among the beta types?**

`BetaUserProfileEnrollEndUserAction` is the variant that makes up `BetaUserProfileAction`. The Action URLs reference defines the relationship in one line:

```
BetaUserProfileAction = BetaUserProfileEnrollEndUserAction
```

**Who performs a `BetaUserProfileAction`?**

The person who opens the action URL performs it. `BetaUserProfileAction` is the type for whatever action that person takes.

**How is the kind of action identified?**

By the `type` field. `BetaUserProfileAction` is discriminated by `type`, so the value found there identifies the variant, and `"enroll_end_user"` marks the enrollment action.

**What is an action URL, and where does it lead?**

An action URL is a link created for a user profile. It sends that profile's end customer to the Verification Portal.

**Which request creates the link?**

The beta Create Action URL endpoint does. It is a `POST` request to the `action_urls` path beneath a specific user profile, which is identified by `user_profile_id`:

```
POST /v1/user_profiles/{user_profile_id}/action_urls
```